An insurance-claims tool runs Claude on both Amazon Bedrock and the Claude API. The company accepted the Platform Zero Data Retention terms this morning, and the on-call engineer wants to know whether qualifying customers can be moved over now, and who can say so.

Eligible traffic moves only after a check that zero data retention (ZDR) access is on. Who performs that check depends on the platform:

| Platform | How access is confirmed |
| --- | --- |
| Amazon Bedrock, Claude Models on Google Cloud (Google managed), Microsoft Foundry | The Anthropic account team confirms it. |
| The Claude API, Claude Platform on AWS, Claude Models on Google Cloud (Anthropic managed) | You confirm the retention settings and send a test request. |

So the engineer waits for the account team on Bedrock. For the Claude API, an organization admin reviews each workspace's retention setting, and one request goes through the eligible customers' workspace to a covered model.